# Worked example: bringing Claude Fable 5.2 into a coding agent in stages

A team runs a long-running coding agent on the Claude API, with its own code assembling each request. The agent uses the advisor tool, a beta feature in which an executor model is paired with an advisor model that is at least as capable.

**Stage one: replace the advisor.** The team wants Claude Fable 5.2 as its advisor while keeping the present executor. It sets `model` in the advisor tool definition to `claude-fable-5-2`, a value that every executor model accepts, and applies the change to new conversations. One helper in the codebase prints the advice text. A Claude Fable 5.2 advisor delivers its advice encrypted, so the team revisits that helper first.

**Stage two: replace the executor and tidy the history.** Later the executor also becomes Claude Fable 5.2. The old code trimmed early messages as sessions grew. That conflicts with the prefix check, which tests whether anything before a thinking block has changed and therefore requires an append-only history. The team adopts compaction on demand (beta, `compact-2026-09-04` header) and decides itself when a summary replaces older turns. For adding or removing tools partway through a session, it uses mid-conversation tool changes (beta), which likewise help keep the history append-only.

**Stage three: choose effort.** Everything starts at `high`, the API default for Claude Fable 5.2. The team compares `xhigh` with `high` on its hardest long-running coding tasks and adopts `xhigh` only where it measures a gain. It runs `max` to learn the model's ceiling. Beyond that measurement, `max` stays reserved for the rare task where time and tokens are of no concern.